Two engineers at a wind-farm maintenance company compare their settings for a tool that summarizes turbine inspection logs with Claude Opus 4.7 on Amazon Bedrock. One file names the model with a string starting `anthropic.`, the other with a string starting `global.`, and each engineer suspects the other of a typo.

Both strings are real. Amazon Bedrock identifies Claude Opus 4.7 with prefixed model IDs, and the prefix depends on which Bedrock platform the code uses:

```text
Amazon Bedrock                      anthropic.claude-opus-4-7
Amazon Bedrock (bedrock-runtime)    global.anthropic.claude-opus-4-7
```

The engineer whose service goes through bedrock-runtime keeps `global.anthropic.claude-opus-4-7`. The one on Amazon Bedrock without bedrock-runtime keeps `anthropic.claude-opus-4-7`. Neither should copy in the unprefixed `claude-opus-4-7`, which is the ID on the Claude API and is not the one listed for either Bedrock platform.